**Reference: Tool Names in the RSVPify Connector for Claude**

The RSVPify connector appears in the Claude marketplace at claude.com/marketplace/plugins/rsvpify, with an "Add to Claude" option, as a way to run event operations in RSVPify end-to-end with Claude. Its listing names tools, and those shown here are grouped by what their names share.

**Guests, seating and check-in**

```
add_guests_from_contacts
add_party_member
assign_guest_to_seat
assign_guests_to_table
check_in_guest
```

The two assignment tools differ in wording: one names a single guest and a seat, the other names guests and a table.

**Bulk tools**

```
bulk_group_guests
bulk_ungroup_guests
bulk_tag_guests
bulk_untag_guests
bulk_update_import_contacts
bulk_update_plus_one_allowance
```

Four of these six names form pairs, group with ungroup and tag with untag. The remaining two begin with `bulk_update_` and refer to import contacts and the plus-one allowance.

**Cloning tools**

```
clone_block
clone_campaign
clone_event
clone_form
clone_seating_chart
clone_section
```

The objects named are a block, a campaign, an event, a form, a seating chart and a section.

**Creation and other tools**

```
build_agent
complete_import
counts_by
create_agenda_item
create_block
create_campaign
create_contact
```

Four names start with `create_` and refer to an agenda item, a block, a campaign and a contact. Blocks and campaigns each appear twice across the groups, once with `create_` and once with `clone_`. Imports appear in `complete_import` and `bulk_update_import_contacts`.